A logistics company opens and closes depots often, and its network team tracks the approved office addresses in one inventory system. Whenever that list changes, someone files a ticket asking an administrator to update which IP addresses the company's Claude organization lists as allowed.

The Admin API can automate this. Since December 9, 2026, it can read and replace an organization's IP allowlist, in beta. The capability covers both Claude Console organizations and Claude Enterprise (claude.ai) organizations.

The two operations are reading the allowlist and replacing it. A sync job can read the current allowlist, compare it with the inventory system, and replace it with the full list of addresses that should be allowed. The capability has its own credential requirements, a beta header and limits, which the team should check before scheduling the job.